**Someone disabled our Claude Desktop deployment's configuration. How do we turn it back on?**

There are two ways. Through the Admin API, write the document to `https://api.anthropic.com/v1/organizations/desktop_config` with `status` set to `active`, sending `config` and `group_settings` along with it because a write replaces the whole document. In the settings interface, go to **Organization settings > Desktop 3P > Connection** and click **Turn on** in the banner. Either route starts serving the configuration to users' apps again. Expect one follow-up step for some people: while the configuration was disabled, apps showed a **Restart required** prompt at launch, and anyone who clicked **Restart** was returned to standard Claude Desktop, signed out. Those users need to sign in again.